`metadata` is one of four Messages parameters that make good assertion targets for test suites moving to the `anthropic` Python SDK 1.x; the others are `max_tokens`, `service_tier` and `stop_sequences`. All four remain in 1.x, unlike `temperature`, `top_p` and `top_k`, which now raise `TypeError` on `messages.create()`. A test that existed only to check that a sampling argument was passed through should be kept and pointed at one of the surviving parameters.

```python
# Old call under test
client.messages.create(..., temperature=0.2)

# New call under test: assert that max_tokens passes through
client.messages.create(..., max_tokens=256)
```